Aboard a research vessel, a logging tool sends dive notes to Claude for cleanup over an unreliable link. Its author wants one limit for establishing a connection and different limits for sending and receiving data, but a single number of seconds can't express that.

In the Anthropic Python SDK, the `timeout` option takes either a float or an `httpx2.Timeout` object. The object is the form meant for more granular control, with separate `read`, `write` and `connect` values:

```python
import httpx2
from anthropic import Anthropic

client = Anthropic(
    timeout=httpx2.Timeout(60.0, read=5.0, write=10.0, connect=2.0),
)
```

Note that the import is `httpx2`. Without any `timeout` setting, non-streaming requests time out after 10 minutes. When a request does time out, the SDK raises `APITimeoutError`, and by default it retries such a request twice.